**`iptables` plus `ip6tables`: one rule per IP version against sandbox pings**

`iptables` handles IPv4 and `ip6tables` handles IPv6 in this pair of rules, which block pings from self-hosted Claude Managed Agents sandboxes on Kubernetes:

```bash
iptables -w -t mangle -I PREROUTING 1 -i veth+ -p icmp --icmp-type echo-request -j DROP
ip6tables -w -t mangle -I PREROUTING 1 -i veth+ -p ipv6-icmp --icmpv6-type echo-request -j DROP
```

Run both on each sandbox node, with `veth+` adapted to the pods' interfaces on that node, and have the node run them at every boot. Then ping one sandbox pod from another again. The result should be `100% packet loss`.